Workspace-level 30-day retention is the Claude API setting that makes a retention-requiring model callable. Some Claude models require 30-day data retention, and requests to them succeed on that count when sent from a workspace where it is enabled. The setting is not limited to the model that needed it. It covers that workspace's requests to all models, so calls to models with no such requirement, such as Claude Opus 5.5, are retained as well when they come from the same workspace.